**Picking a model when effort has to vary between turns**

An app that plans to adjust effort with a `system` message in the middle of a chat has to run on a model that accepts it. Claude Fable 5 does not. The candidates are `claude-haiku-5-5`, `claude-sonnet-5-5`, `claude-sonnet-5-6`, `claude-opus-5`, `claude-opus-5-5`, `claude-opus-5-6`, `claude-mythos-5-1`, `claude-mythos-5-2`, `claude-fable-5-1` and `claude-fable-5-2`. These are the supported models for per-message effort, which is in beta. On a cloud platform, check that platform's own list, because it can be shorter.